A contractor has inherited a Linux video application that won't build, and the messages keep changing as she works. She wants one place that sorts these failures by kind.

The Zoom plugin, a partner-built Claude plugin in Anthropic's knowledge-work-plugins GitHub repository, includes such a page for the Zoom Video SDK for Linux. It is titled "Common Build Errors" and lives at `partner-built/zoom-plugin/skills/video-sdk/linux/troubleshooting/build-errors.md`. The page groups problems into five categories: CMake errors, linker errors, header include errors, runtime errors and compiler errors. Most entries are headed by the exact error message, such as "Could not find glib-2.0" or "pure virtual method called", followed by a fix, usually shell commands or CMake lines. She can match the message on her screen to a heading and apply the fix listed under it.